**Q: Am I right that Claude Enterprise smart reports suggest changes as well as describing what happened? A colleague mentioned recommendations.**

Your colleague is correct. Smart reports, the Claude Enterprise feature that shows what a team gets done with Claude and what it costs, include a single list of recommendations. That list names two kinds of things: recurring workflows to turn into skills, and rules to add to your code repository. It comes alongside the descriptive part of the report, in which Claude groups a sample of the team's transcripts into workstreams and shows the spend for each, the deliverables produced, and the most common points of friction.